An associate who has installed Anthropic's Investment Banking plugin learned the trade at a firm that used different vocabulary from his current team. He wonders whether his usual name for the buyer-facing sale document will bring up the right help, or whether he must phrase his request in one particular way.

The relevant piece is the cim-builder skill, from the anthropics/financial-services repository on GitHub. Its description lists six trigger phrases: "CIM", "confidential information memorandum", "offering memorandum", "info memo", "draft CIM" and "sell-side materials". A CIM is a Confidential Information Memorandum, so both the abbreviation and the full name are covered, along with the two alternative names.

The skill is meant for three jobs: preparing sell-side materials, drafting a CIM, and organizing company data for a sale process. If he asks for an offering memorandum or an info memo, he is using wording that the skill lists.